`ShareOnboardingGuide` is a Claude Code tool that uploads `ONBOARDING.md` and gives back a share link. Teammates open that link in Claude Code. The tool is called from the `/team-onboarding` command once the guide has been written. It is available to claude.ai subscribers on Team and Enterprise plans. A permission rule that matches every use of it is the name `ShareOnboardingGuide` written without parentheses.